**MCP Tool Monitoring hook pattern**

MCP Tool Monitoring is a pattern in the hook patterns reference of Anthropic's plugin-dev plugin for Claude Code; MCP stands for Model Context Protocol. It protects against destructive MCP operations with a prompt-based PreToolUse hook whose matcher is the pattern "mcp__.*__delete.*". The prompt asks whether the deletion is intentional, whether it can be undone and whether backups exist, and says to return 'approve' only if safe.

```json
{
  "PreToolUse": [
    {
      "matcher": "mcp__.*__delete.*",
      "hooks": [
        {
          "type": "prompt",
          "prompt": "Deletion operation detected. Verify: Is this deletion intentional? Can it be undone? Are there backups? Return 'approve' only if safe."
        }
      ]
    }
  ]
}
```